**Q: My `system` prompt is a Python string. Must I restructure it into a list of blocks to get Claude prompt caching?**

With automatic caching you can leave it as a string. Automatic caching means placing `cache_control` at the top level of the Messages API request, alongside `model` and `max_tokens`. Since the marker isn't attached to any block, `system` needs no block structure to hold it:

```python
import anthropic

client = anthropic.Anthropic()
response = client.messages.create(
    model="claude-opus-5-6",
    max_tokens=16000,
    cache_control={"type": "ephemeral"},
    system="You are an expert on this large document...",
    messages=[{"role": "user", "content": "Summarize the key points"}]
)
```

This request caches its last cacheable block. The list form of `system` is what you use for manual caching, where `cache_control` goes on the system text block itself.